Claude visits forum threads and hobby blogs for a board game recommendation app, and the developer wonders why reading public pages would call for any protection. Nobody types commands into the agent except the developer.

The pages themselves are input. With the browser toolset in the Python and TypeScript SDKs (in beta), an agent on a supported model such as `claude-opus-5-6` chooses its next action from the pages it reads. A page, or text that someone injected into a page, can attempt to reach internal services. It can attempt to pull files off the machine that hosts the browser, and it can attempt to trigger actions with real effects. A forum post written by a stranger is one such place for injected text. Unless the browser is a throwaway, the developer should add safeguards first, starting with a URL policy that refuses every `navigate` URL the task doesn't need.